**The transparency log after Access Transparency ends**

The transparency log (beta), Anthropic's append-only signed record of an organization's Access Transparency events, loses nothing if the organization stops using Access Transparency. It stays readable and verifiable through the same endpoints, so verification can go on as before. Enabling Access Transparency again later continues the same log, and consistency proofs, which show the log extends an earlier checkpoint, span the gap.